**What runs outside Claude Code's sandbox**

Three kinds of programs escape the sandbox on a developer's computer: mods, local MCP servers, and hooks. Developers can also, unless that default is changed, exclude commands from sandboxing. These gaps remain even when an administrator requires Claude Code's Bash sandboxing, a feature that should not be treated as a security boundary. For whatever else runs on the machine, the controls to use are the organization's firewall and device management tools.